# Video parameters in the `@zoom/rtms` SDK

The partner-built Zoom plugin in Anthropic's `knowledge-work-plugins` repository includes a quickstart for Zoom's official `@zoom/rtms` SDK. This package receives RTMS media, such as audio, video and transcripts, from Zoom meetings, webinars and Video SDK sessions. Each connection is a `client` created with `new rtms.Client()`, and the video it receives is shaped by one call, `setVideoParams`, which takes numeric codes.

```javascript
client.setVideoParams({
  contentType: 3,    // RAW_VIDEO
  codec: 7,          // H.264
  resolution: 2,     // HD (720p)
  fps: 25,
  dataOpt: 3         // Single active speaker
});
```

Read field by field, this example asks for raw video (`contentType: 3`), encoded as H.264, at 720p and 25 frames per second, showing the single active speaker.

**Codec.** Three formats are listed. The value 5 gives JPG, 6 gives PNG and 7 gives H.264.

**Resolution.** Four sizes are numbered upward from the smallest:

| Value | Name | Size |
|---|---|---|
| 1 | SD | 480p |
| 2 | HD | 720p |
| 3 | FHD | 1080p |
| 4 | QHD | 1440p |

**Frame rate.** The `fps` field runs from 1 to 30, but the ceiling depends on the codec. H.264 may use the full 30, while JPG and PNG stop at 5. The 25 in the example is therefore within range only because the codec is 7; with codec 5 or 6 it would exceed the limit.

**Stream selection.** For video, the one `dataOpt` value that the quickstart's option table lists is 3, the single active speaker.